The Zoho Bigin connector, according to its listing in the Claude marketplace, enables users to manage their sales pipeline and customer relationships directly through AI. Among the things the listing says it can help with is supporting day-to-day sales and CRM (customer relationship management) workflows through natural language. The connector appears in the marketplace under the name Bigin by Zoho CRM.